`GetAudioDeviceTestHelper()` is one of five settings accessors on `IZoomVideoSDK`, the main interface of the Zoom Video SDK for Windows. Its name begins with a capital G, unlike the other four, and it returns `IZoomVideoSDKTestAudioDeviceHelper*`. The remaining accessors are `getAudioSettingHelper()`, `getVideoSettingHelper()`, `getShareSettingHelper()` and `getNetworkConnectionHelper()`, as declared in the Zoom plugin's Windows API reference in anthropics/knowledge-work-plugins.

```cpp
// Settings
virtual IZoomVideoSDKAudioSettingHelper* getAudioSettingHelper() = 0;
virtual IZoomVideoSDKVideoSettingHelper* getVideoSettingHelper() = 0;
virtual IZoomVideoSDKShareSettingHelper* getShareSettingHelper() = 0;
virtual IZoomVideoSDKTestAudioDeviceHelper* GetAudioDeviceTestHelper() = 0;
virtual IZoomVideoSDKNetworkConnectionHelper* getNetworkConnectionHelper() = 0;
```